**Grader (prompt evaluation)**

A grader is the component of a prompt evaluation workflow that takes a model's output and returns measurable feedback about it. Claude Academy's course on Claude with Google Cloud's Vertex AI presents this feedback as an objective signal of output quality. The feedback is typically a number between 1 and 10, where 10 represents high quality and 1 represents poor quality.